On a Monday morning, two engineers at a community radio station's playlist-assistant vendor were each editing the company's Anthropic alert addresses. One save went through. The other returned a `409`, although the change was only a new description.

That status can signal a timing clash in organization webhooks, the beta Claude API feature managed through the Admin API under `/v1/organizations/webhooks`. When another request changes the organization's endpoints at the same time as yours, your request gets a `409`. The fix is to retry it: send the same `POST /v1/organizations/webhooks/{webhook_endpoint_id}` again, with the `anthropic-beta: webhooks-2026-10-07` header.

A `409` has one other cause: the request would make two enabled organization webhook endpoints share a URL. Repeating such a request doesn't resolve the duplicate, so if retries keep failing, list the endpoints and compare their URLs.